**Q: Hi! First agent here. Claude calls tools maybe twenty times per task, and I'd like it reminded of the step limit each time without wrecking my cache. What should the message list look like?**

Only ever append. After each `tool_result` message, add a fresh `role: "system"` message with `clear_at: "next_user_message"` (beta `mid-conversation-system-clear-at-2026-08-21`, on models and platforms that support mid-conversation system messages). Never delete the older copies.

```json
{"role": "user", "content": [ ...tool_result blocks ]},
{"role": "system", "content": "This app received the following while you were working. Stop after 20 steps.", "clear_at": "next_user_message"}
```

Old copies are cleared after one turn and cost no input tokens, while deleting them would make the prompt cache miss from that point. Claude Sonnet 5.5 is the exception: it can ignore reminders sent after every tool result, so skip the pattern there. Claude Opus 5.6 might ignore one unless it names its origin, hence the opening line above.